Aura Intelligence, a workforce analytics company that classifies job titles across industries and languages, achieved 94% overall classification accuracy with Claude in Amazon Bedrock. The figure comes from Anthropic's case study of the company. Results were higher in three key sectors: in tech, finance and medical, the case study reports that classification accuracy reached 100%.